**`items.initial_events.user_message.content.text` in `anthropic_beta_deployments`**

`items.initial_events.user_message.content.text` is the text block of an initial user message in the `anthropic_beta_deployments` data source, part of the Anthropic Terraform provider (public beta). Its nested schema has a single attribute, also named `text`: a read-only String that holds the text content. The block sits beside `document` and `image` in the message's `content`, which is an array of content blocks.

```
items.initial_events.user_message.content.text
  text  (String)
```